**Do I need to maintain my own lookup table to join Claude's analytics spend to input, cache and output token counts?**

No lookup table is needed. Add `group_by[]=token_type` to your `GET /v1/organizations/analytics/cost` request in the Usage and Cost Analytics API. Every `token_type` value that comes back is the name of the matching field in the response from `GET /v1/organizations/analytics/usage`, which has fields such as `uncached_input_tokens`, `cache_read_input_tokens` and `output_tokens`. A cost row whose `token_type` is `output_tokens` therefore divides by that group's `output_tokens` count. For the division to give a real rate, both reads need the same date range and the same `model` and `service_tier` grouping, and remember that the cost amounts are in cents.